The competitive-analysis skill belongs to the market-researcher plugin in Anthropic's anthropics/financial-services GitHub repository, and it builds competitive landscape decks. Its analysis workflow is numbered from Step 0 to Step 9. In order, the steps are industry-defining metrics, market context, industry economics, target company profile, competitor mapping, positioning visualization, competitor deep-dives, comparative analysis, strategic context and synthesis. Because the count begins at zero, the workflow has ten steps, and choosing the industry's metrics comes before everything else.